Configuring what Claude Code can reach for a team depends on knowing which teams will have it and what their code touches. A Claude Enterprise admin should therefore supply exactly that: the names of the groups being granted Claude Code, each paired with what that group's code touches. The person who receives this information is the platform lead, who owns the boundary configuration held in Claude Code managed settings.